**I can't fix everything at once. Is there a recommended sequence?**

There is. The seo-ai-visibility audit checklist in Anthropic's Small Business plugin gives a usual order that it says holds for most small sites:

1. Unblock crawlers that are accidentally disallowed.
2. Fix content that only renders in JavaScript.
3. Correct wrong or contradictory facts.
4. Add schema.org structured data.
5. Publish llms.txt.
6. Claim and complete business listings.
7. Fix titles and meta descriptions.
8. Rewrite thin or unanswering content.

The checklist presents this as the usual order for most small sites, not all of them. Each finding on a given site still gets its own impact and effort score.